What changes when AI agents operate on the same platform where teams work? Anthropic took up that question in the third entry of its series on building human-agent teams, after one post on its own lessons with multiplayer AI and another on Slack's conversion of workplace conversation into context for agents. For the third entry, Aleksandra Todorova and Kristen Swanson relied on a talk with Asana Chief Product Officer Arnab Bose. The piece appeared on claude.com on September 29, 2026, titled "Agents you can coach: how Asana builds human-agent teams with Claude."